Beatriz, a nonprofit communications manager, keeps one enormous Claude chat open for everything, runs it on Opus, and re-uploads the same style guide daily. Her pay-as-you-go charges beyond her Pro plan keep climbing.

Those charges are usage credits, billed at standard API rates after a Pro, Max, or Ultra plan's included limits are reached. Several habits keep them down. For most tasks, she can use the most efficient Haiku model or the most recent Sonnet model, which have lower token costs than Opus models. If her plan has a session limit, she can plan intensive work around the five-hour windows. Starting a new chat for each topic keeps the context window small. The style guide belongs in project knowledge instead of being re-uploaded. A conservative spending cap, adjusted later as needed, limits the monthly total.